An application calling Claude Opus 5.6 through the Messages API needs a way to tell a declined request from an answered one, because the model's safety classifiers can turn a request down. The signal is a stop reason equal to `"refusal"`, tested in Python like this:

```python
response = client.messages.create(...)

if response.stop_reason == "refusal":
    pass  # handle the declined request here
```

To learn which category applied, read `stop_details.category`. Java and PHP developers use `stopDetails.category`, while C# and Go developers use `StopDetails.Category`.